A DevOps engineer's company has a second AWS account with its own Amazon Bedrock allotment sitting idle, while the main account carries all the Claude traffic. She wants the Claude apps gateway to overflow into it.

The pattern in `gateway.yaml` is one Amazon Bedrock upstream per account, each with a distinct `name:`. An empty `auth: {}` means the default credential chain, which uses the pod's identity. The second account needs its own way in, and adding `assume_role` reaches it with short-lived credentials:

```yaml
upstreams:
  - name: bedrock-main
    provider: bedrock
    region: us-east-1
    auth: {}
  - name: bedrock-acct2
    provider: bedrock
    region: us-east-1
    auth: {}
    assume_role:
      role_arn: arn:aws:iam::222222222222:role/claude-gateway-bedrock
```

Alternatively, she can put a bearer token or explicit credentials in `auth:`, such as `aws_access_key_id: ${ACCT2_AKID}` and `aws_secret_access_key: ${ACCT2_SK}`.